To reach the on-call dashboard at `localhost:8501`, clone anthropics/cwc-workshops, create and activate a virtual environment, and run these commands from the workshop directory, placing `ANTHROPIC_API_KEY` in `.env` after the copy step:

```bash
pip install -r requirements.txt
cp .env.example .env
python data/generate_log.py
streamlit run app.py
```

The prerequisites are Python 3.10+, Claude Code and an Anthropic API key, which the organiser hands out when the material is run as a workshop. These steps prepare Anthropic's Ship Your First Managed Agent sample, in `ship-your-first-managed-agent/`.